A neighborhood classifieds site reviews ads overnight by putting several in each Claude API prompt and asking which ones violate its unsafe content categories. The developer began with ten ads per request and is tempted to put in several hundred to save more money.

This setting is the batch size: the number of messages included in one moderation prompt. Larger batch sizes can lower costs, but they might also lead to a slight decrease in quality. Finding the optimal size for a specific application might require some experimentation.

For the classifieds site, one experiment is to run the same set of ads at a few different sizes and compare cost against moderation quality, using metrics such as precision and recall. As batches grow, the `max_tokens` parameter in the API call might also need to increase to accommodate longer responses.